**Claude Platform**

Claude Platform is Anthropic's offering for developers who want to build Claude into their own products. It is meant to carry a builder the whole distance from a first call to production. Three things are named as the means for doing that: the API, Claude Console, and MCP, which stands for Model Context Protocol. Claude Academy has a page devoted to Claude Platform at academy.claude.com/products/platform, which collects courses and articles for people building on it.